**When to skip the usual sandbox chart upgrade**

The upgrade guide for self-hosted Claude Managed Agents includes a `helm upgrade` for the sandbox chart, but there is a case where the migration path for your GKE version replaces it. If you're upgrading the release and also moving sandboxes from Agent Sandbox `v1alpha1` to `v1beta1`, bring the server chart up to date and then take that version-specific path. The rule covers clusters whose GKE version is at least 1.36.3-gke.1767000.